While wiring up a course platform, Aiko finds two blog posts that give different paths for the same Zoom call. She needs an authoritative place to check which method and path are real.

Zoom's official REST API documentation is the API Hub at https://developers.zoom.us/api-hub/. It publishes OpenAPI endpoint inventories, one per domain, at this address pattern:

```
https://developers.zoom.us/api-hub/<domain>/methods/endpoints.json
```

Aiko also has the partner-built Zoom plugin from Anthropic's knowledge-work-plugins repository. Its `build-zoom-rest-api-app` skill says that most domain files under its `references/` folder are aligned to these `endpoints.json` inventories, and that they should be treated as the local source of truth for method and path discovery. For a meeting call, she opens `references/meetings.md` and uses the method and path listed there. The skill's claim covers most domain files, not all of them, so the API Hub inventory remains available as the official check.